**`in`, `has` and equality terms in Google Drive API v3 `q` searches**

`parents`, `owners`, `writers` and `readers` use the `in` operator in the `q` search parameter of `files.list`. `properties` and `appProperties` use `has`. The terms `trashed`, `starred`, `sharedWithMe`, `visibility` and `shortcutDetails.targetId` take `=` or `!=`. These examples come from the google-drive-api skill's reference in anthropics/claude-tag-plugins:

```
'FOLDER_ID' in parents
properties has { key='x' and value='y' }
trashed = false
visibility = 'anyoneWithLink'
```